The subscription ID and the directory (tenant) ID together identify a Microsoft Azure subscription when you link it to an Anthropic organization in the Verification Portal. You type both after selecting Microsoft Azure in the **Link account** form. The subscription has a prerequisite as well: a Claude model must already be deployed in Microsoft Foundry inside it. These steps don't apply if your own customers use Claude through your product on Claude in Microsoft Foundry, since your Anthropic account team handles that link.